**Q: I live in VS Code. Can I add or remove MCP servers for Claude Code, or make my own output style, without dropping to a terminal?**

Both became possible in the Claude Code VS Code extension with version 2.1.261 (September 4, 2026).

For MCP (Model Context Protocol) servers, the MCP servers dialog gained an Add server form and a Remove action, so servers can be added and removed without leaving the IDE.

For output styles, open the Output styles menu and choose the "Build a custom style" walkthrough, which that release also added. It writes a custom output style file for you and lists the new style right away.